**Platforms that offered Claude Fable 5.1 at launch**

When Anthropic released Claude Fable 5.1 (`claude-fable-5-1`), the successor to Claude Fable 5, on September 1, 2026, the model could be reached on five platforms:

1. The Claude API
2. Claude in Amazon Bedrock
3. Claude Platform on AWS
4. Claude Models on Google Cloud (Google managed)
5. Claude in Microsoft Foundry

Claude in Amazon Bedrock and Claude Platform on AWS were listed as separate offerings, and each carried the model at launch.